A Python developer at a wine importer has an agent that reads producer price sheets all afternoon. She wants old sheets dropped from the conversation and Claude's notes kept in files, but isn't sure whether that takes one call or two.

It takes one. The memory tool holds the notes, and tool result clearing, a context editing strategy in beta, removes old tool results. A single `client.beta.messages.create` call declares the memory tool in `tools`, lists the beta in `betas` and sets the edit in `context_management`:

```python
response = client.beta.messages.create(
    model="claude-opus-5-6",
    max_tokens=4096,
    messages=[{"role": "user", "content": "Start comparing the price sheets."}],
    tools=[{"type": "memory_20250818", "name": "memory"}],
    betas=["context-management-2025-06-27"],
    context_management={"edits": [{"type": "clear_tool_uses_20250919"}]},
)
```

With no options set, clearing starts past 100,000 input tokens and keeps the 3 most recent tool uses. Claude Opus 5.6, used here, and Claude Sonnet 5.6 get no API warning before clearing, so she should test whether Claude saves its notes in time.